Treat `budget_tokens` as a per-conversation constant when caching matters. The field sets the fixed budget for extended thinking, the deprecated Claude API setting for earlier models such as `claude-sonnet-4-6`, and its value is part of the cached prompt. A different number on a later request makes the cached messages miss, and cache hits drop to zero. Choosing the budget before the first turn and sending that same value on every request of the conversation avoids the problem.